Claude 101, the Claude Academy course on using Claude for everyday work, has 13 lessons and 1 quiz, with a listed length of 2.5 hours. It contains the most lessons of the three "Start here" courses in the Claude for higher education collection. Its topics include effective prompting, projects, artifacts, skills, and connected tools.